"How do I get Claude to remember this the next time the user comes back?" On the Claude API, the need is for files that outlive a single session and that Claude can manage itself: write one, open it later, revise it, or remove it when it is no longer wanted. Claude 4 and later models get these four abilities over a persistent directory through the memory tool, with the developer's application executing each requested file operation.